**We're on the Start tier and expect a busy month. Can I type $800 into the monthly spend limit field in the Claude Console to buy some room?**

No. A spend limit that you set yourself cannot exceed your current tier's cap, and the Start tier's monthly cap is $500 USD. The setting exists to control Claude API costs by holding spending below the cap. To use it that way:

1. Go to Spend limits in the Claude Console at `platform.claude.com/spending/spend-limits`.
2. Beside your organization's **Monthly spend limit**, click **Adjust limit** or **Set limit**.
3. Enter a new value, such as $300.

Spending more than $500 in a month requires a higher cap. The Build tier's cap is $1,000 USD.